When a trademark search turns up a meaningful hit, a freedom-to-operate (FTO) review surfaces a patent the product plausibly reads on, or an open source review finds a GPL-family dependency in a distributed product, someone has to receive the memo and someone has to decide. Anthropic's ip-legal plugin, in the claude-for-legal repository, collects those names during setup. Its cold-start-interview skill has Claude ask about memo recipients and decision-makers for the clearance conflict, the FTO blocker and OSS copyleft in a 1-2 minute step called Part 5: Escalation.